**Decision guide: shortening a long Claude Fable 5.1 conversation**

Long sessions on the Claude API eventually need trimming. The method matters because of the prefix check, which passes a thinking block only while the system prompt, tool list and earlier messages ahead of it are unchanged.

**Should the conversation be shortened yet?** Perhaps not. On Claude Fable 5.1, a cache read is priced at $0.25 USD per million tokens, which is 2.5 percent of that model's input price. Other models have their own cache read prices. At this rate, compacting early (condensing the history to make it shorter) in order to save money can be the wrong balance between cost and intelligence. Try later compaction points and compare the results.

**Can the server do the trimming?** If so, use server-side compaction or context editing. Either one removes the need for your code to edit earlier turns.

**Must your own code write the summary?** One workable approach is a full replacement. The next request contains a single summary message and the new user turn, with nothing else from the old history. Since no thinking blocks survive, there is nothing to fail the prefix check, and Claude Fable 5.1 thinks afresh about the compacted conversation.

**What should be ruled out?** Avoid summarizing the older turns in place while keeping later ones. The thinking blocks after the summary now have an altered prefix and fail the check, and the prompt cache is invalidated from the rewritten point on. Two other edits have the same pair of effects: per-turn reminders that are injected and then removed, and a system prompt that changes mid-session.